Whenever a new analyst joins a sports statistics firm, someone asks which add-ons Claude has in the analytics Slack channel, and the on-call engineer screenshots a settings screen. He would rather run a short Python script.

The Claude Tag API can answer the question. It is in beta and limited to Claude Enterprise organizations. A Claude Tag Bundle gives Claude tools in the Slack channels and workspaces it's attached to, and the Python SDK reads a Bundle's plugins when given its ID:

```python
import anthropic

client = anthropic.Anthropic()

result = client.beta.organization.claude_tag.bundles.plugins.retrieve(
    "capp_011CZkZjLP1cWxj5EtMmdgbq"
)

for plugin_id in result.plugin_ids:
    print(plugin_id)
```

`ANTHROPIC_API_KEY` must hold an Enterprise Admin API key with the `read:claude_tag` scope. The IDs arrive in `result.plugin_ids`, and that list can include plugins that don't load, such as deleted ones.